Mastercard Developers, a plugin in the Claude marketplace, is described in its listing as letting AI agents do three things: discover Mastercard services, retrieve integration guides and generate accurate code. The listing says that agents can do this "without relying on stale training data," and it describes the plugin's access to Mastercard's API catalog as live.